`CompanyName_DataPack_YYYY-MM-DD.xlsx` is the filename pattern for a completed data pack, combining the company name, the word DataPack and a year-month-day date. The Excel workbook is saved to outputs with that name, and every quality control check has to be passed before delivery. Both requirements belong to the final delivery checklist of datapack-builder, a skill that Anthropic includes in the investment-banking plugin of its financial-services repository on GitHub.